**Memo to a new teammate: our rules for long Messages calls in Go**

You asked why our Anthropic Go SDK code treats short and long requests differently.

Short non-streaming calls get two time bounds:

```go
ctx, cancel := context.WithTimeout(context.Background(), 5*time.Minute)
defer cancel()

message, err := client.Messages.New(
	ctx,
	anthropic.MessageNewParams{
		MaxTokens: 1024,
		Messages: []anthropic.MessageParam{
			anthropic.NewUserMessage(anthropic.NewTextBlock("What is a quaternion?")),
		},
		Model: anthropic.ModelClaudeOpus5_6,
	},
	option.WithRequestTimeout(20*time.Second),
)
```

The context's 5 minutes cover the request with all its retries and keep counting down when a retry begins. The 20 seconds apply to each attempt.

Long outputs we stream. A big `MaxTokens` without streaming invites trouble, since some networks might close a connection that has been idle for a while, leaving a failure or timeout and no response from Anthropic. The SDK also guards against this itself: when `MaxTokens` implies an estimate above 10 minutes for a non-streaming Messages request, it sends nothing and returns `streaming is required for operations that may take longer than 10 minutes`. The recommended answer is `client.Messages.NewStreaming()`.

Be careful when copying the snippet above for a long request. Any non-zero `option.WithRequestTimeout()` passed directly to the client or request turns that error off, including 20 seconds, which may be far too short for the response. A context timeout alone leaves the error in place. If you really must skip streaming, choose a request timeout long enough for the response and accept that an idle connection can still drop. Should the response headers need more than 10 minutes, also pass your own client, for example `option.WithHTTPClient(&http.Client{})`.